When Ravi types `./scripts/plugin-path.sh` in his project folder, it prints the plugin's location correctly. Placed in his team's Claude Code marketplace entry, the same line makes the install fail.

The cause is the working directory. For a `command` plugin source, the `marketplace.json` entry type that runs a local tool to find a plugin directory, Claude Code runs the command from the user's home directory. A path relative to Ravi's project doesn't lead to his script from there. The command should be an absolute path or a command on `PATH`, as in:

```json
{
  "name": "formatter",
  "source": {
    "source": "command",
    "command": "my-tool claude-plugin-path"
  }
}
```

The shell matters as well. Claude Code uses `sh`, or `cmd.exe` on Windows, so Ravi writes a command line that works under both, because some of his teammates use Windows.